Several short hex strings and a signature error are what a developer at a board-game rental service finds in the output of the morning Access Transparency check. Is the binary outdated, or is something wrong?

On a checkpoint signature failure, `axt-verify` (the verifier for the beta transparency log) prints the key hash of every signature on the served checkpoint, plus the hash of the trusted key whose signature is missing or invalid. Each is 8 hex digits, to be looked up in Anthropic's published key fingerprints.

She finds the ECDSA key listed as signing on the run's date; on a planned rotation's switch date, that is the old or new key, whichever the checkpoint names. If the checkpoint has that hash while `axt-verify` trusts a different ECDSA key, she installs the release carrying the signing key. Every other case, an unlisted hash included, is a security finding.